Before testing newer Claude models, the maker of a podcast chaptering tool wants a rough cost for each tier at low effort, to decide which ones deserve a run. His plan is to multiply each tier's prices by the token counts from production.

A Claude model × effort cost search does this with a cost-plausibility screen, and the projection must be made at matched effort. Each candidate tier's low-effort cell is estimated as that tier's token prices times a low-effort billing texture, meaning the token usage profile of a low-effort run. The round-0 diagnostic, the profiling step before the grid, already bought that texture on the old model.

If he has only the texture from the baseline's own effort level, he must discount it by the effort ratio measured in round 0 before applying the screen's bar.